Sorting a set of documents by how relevant they are to a query is the task of a reranker, and Voyage AI by MongoDB exposes its rerankers through `rerank()`. Most applications should choose the most accurate one, `rerank-3`. Where latency and cost take priority, `rerank-3-lite` is the model built for that. Their respective predecessors are `rerank-2.5` and `rerank-2.5-lite`, and a 32,000-token context applies across both generations.